A conference speaker rehearsing a live coding-agent demo hand-edits a few files in the app the agent produced and commits them alongside the agent's work. Before the next rehearsal she plans to wipe the environment, and she asks whether her edits will survive.

They will not if they sit on `agent-runtime`. In the riv2025-long-horizon-coding-agent-demo repository, Anthropic's archived AWS re:Invent 2025 demo, that branch is ephemeral and exists purely as the output target for the current build. The reset command deletes it both locally and remotely:

```bash
make reset
```

The onboarding guide tells developers not to put anything they care about on `agent-runtime`. Her edits need to be kept somewhere other than that branch before she resets.